**If an event type supports poll, push and webhook, which one will the SDK go with? I figured polling would be the default since it's simplest.**

Polling typically comes last. For MCP Events, the Model Context Protocol extension in Beta, SDKs usually prefer webhook (`events/subscribe`) when the client has a callback endpoint. Push (`events/stream`) is next, and poll (`events/poll`) follows that. A client with no callback endpoint would therefore typically end up on push before poll. This order is typical SDK behavior, and you aren't locked into it: a client can override the choice for each subscription, picking from the modes that the event type lists.